**Design note: grading RAG answers with Claude as the judge**

*Context.* Retrieval augmented generation (RAG) supplies Claude with documents from a knowledge base when it answers a question. An end-to-end evaluation checks the final answer. This note describes the design in the Claude Cookbook guide "Retrieval augmented generation" of July 2, 2024, whose recorded run used Claude 3 Haiku for generation and Claude 3.5 Sonnet as the judge.

*Inputs and output.* For every question, the judge compares a Generated Answer with a reference called the Correct Answer. Its verdict is XML: a `content` element wrapping an `explanation` and an `is_correct` flag of true or false.

```xml
<content>
<explanation>...</explanation>
<is_correct>false</is_correct>
</content>
```

*Grading rule.* Substance decides the verdict, and wording does not. A rephrased answer passes, as does one with extra detail that contradicts nothing. An answer fails when it leaves out a critical piece of information or conflicts with the reference.

*How the rule played out.* One question concerned the capabilities that let Claude power interactive systems and personalize user experiences. The reference named question answering and text analysis, the latter including sentiment analysis and understanding preferences. The Generated Answer discussed multimodal input and tool use. Claude 3.5 Sonnet acknowledged that Claude has those capabilities and still marked the answer incorrect, because the two key enablers were missing.

*Known failure mode.* A model writes the verdict, so parsing it can fail. The recorded run logged "XML parsing error: mismatched tag" on one question and then carried on through the rest. A harness built on this design should log a parsing failure without letting it end the run.